**What came out of the November 6 and 7 reruns of Fable 5.2 and Opus 5.5?**

**Answer:** They varied how the search tool handled long queries in Anthropic's DeepResearch Bench II research-agent measurement. On November 3, 2026, pre-release Claude Fable 5.2 at `high` effort had trailed Claude Opus 5.5 at `medium` by 1.9 points on 44 tasks, with queries over 120 characters cut short.

The follow-up ran three times per model in each of two sets: one cut long queries as before, the other refused them. On the 43 tasks scored in both sets, Fable 5.2 trailed by 0.9 points with the cut (95% interval 1.0 above to 2.7 below) and by 1.9 points with refusal (0.0 to 3.7). The 1.0-point difference between those gaps (0.8 smaller to 2.8 larger) was not a measurable change.